Priya maintains a desktop coding assistant that launches local tool servers as subprocesses. Some of her users run freshly updated servers, others run ones written long ago, and her app currently guesses which kind it has by trying a real request first.

The Model Context Protocol (MCP) stdio transport, specification version 2026-07-28, gives a cleaner opening move. Modern MCP versions carry metadata on every request, while a legacy version requires an `initialize` handshake. A client that supports both kinds SHOULD send `server/discover` as a probe before any other request, with its preferred modern version set in `_meta`. For Priya, that means the first line her app writes to the server's `stdin` is the `server/discover` request. Calls such as `tools/call` wait until the probe's outcome has told her whether the server is modern or legacy.